# The Compliance API's List organizations endpoint

Anthropic's Compliance API includes an endpoint for enumerating organizations. A request to `GET /v1/compliance/organizations` returns the organizations that sit under the parent organization. The operation is called List organizations.

Results arrive in a defined order. The endpoint sorts by creation date, ascending, so the earliest organization leads the list and more recently created ones follow it.

## The outer object

Every response is a JSON object with three top-level fields:

- `data` is the array of organization objects.
- `has_more` is a boolean that says whether further records exist beyond the current result set.
- `next_page` is an optional field, a string or null, that carries the token for retrieving the next page.

The first field holds the content, and the other two describe where the caller stands in the full list.

## The organization object

Each element of `data` describes one organization:

| Field | Type | Meaning |
|---|---|---|
| `created_at` | string | When the organization was created, in RFC 3339 format |
| `name` | string | The organization's name |
| `uuid` | string | The organization's unique identifier, in UUID format |
| `organization_type` | optional string or null | The kind of organization |

A `created_at` value looks like `2025-03-12T18:22:41.123456+00:00`, and a `uuid` looks like `a1b2c3d4-e5f6-4789-a012-3456789abcde`. Creation time is the sort key, so reading down the `data` array moves forward in time. Of the four fields, only `organization_type` is optional, so code that reads it should allow for the field being absent or null.